The frontend design skill is an Agent Skill that Anthropic uses to show what adding a single skill to an agent can do. It provides specialized guidance on typography, color theory and animation, and it activates only when building web interfaces. This selective loading comes from progressive disclosure, the approach in which only a skill's name and description are shown to the model until the skill is needed.